**Making a morning Slack summary show actions**

A morning summary can do more than retell yesterday's conversation: it can also bring up the items that need somebody to act. Getting that result depends on the wording of the scheduling message you send to @Claude in Slack. Ask for anything that looks like it's "waiting on someone," and the scheduled Claude Tag rollup will surface those actions alongside its summary of open threads.